**Q: Reference merchant agent in anthropics/commerce-agents: who does it serve, and what jobs does it cover?**

It works with an operator inside their back office, over a single `MerchantBackend`. That backend is defined in `merchant_agent/backend.py`, where `merchant_agent/` is short for `merchant-agent/core/merchant_agent/` in the repository. The agent has five flows, and each one is a skill in the `merchant-agent/skills/` directory:

- performance-insights
- catalog-listings
- inventory-operations
- pricing-promotions
- marketing-campaigns

All five belong to the same agent, which operates over that one backend.